Opening a certificate in a desktop viewer is how a toy maker's developer used to judge whether it would work for Claude's access to product specs. She wants commands with exact expected output.

For your own server certificate on a Claude Enterprise MCP tunnel, two OpenSSL 3 commands cover trust and hostnames. Run them where `ca.crt` and `tls.crt` are kept, replacing `docs.abc123.tunnel.anthropic.com` with one of your routes' hostnames:

```bash
openssl verify -CAfile ca.crt -no-CApath -no-CAstore -x509_strict -purpose sslserver \
  -auth_level 2 -verify_hostname docs.abc123.tunnel.anthropic.com tls.crt
openssl x509 -in tls.crt -noout -ext subjectAltName
```

The first must print `tls.crt: OK`. The second must list each route's hostname, or the wildcard for your tunnel domain, as a `DNS:` entry. A full pass also requires the key check, and these commands don't show that the certificate authority (CA) is active on the tunnel.